**The `type` field of `FederationRule`**

`type` is a top-level field of the `FederationRule` object that the Claude API returns from Update Federation Rule (`POST /v1/organizations/federation_rules/{federation_rule_id}`). In the endpoint's example 200 response its value is the string `"federation_rule"`. The nested `target` object has a separate `type` field, whose example value is `"service_account"`. This excerpt shows the top-level one:

```json
{
  "id": "fdrl_01SDCCSbTxrXDpWc1phhtcfK",
  "type": "federation_rule"
}
```